**Decision guide: what a device protocol states for each regulatory pathway**

When the clinical-trial-protocol skill in Anthropic's healthcare plugin (repository anthropics/healthcare) drafts a protocol for a medical device, its Step 2 instructions have Claude write a four-part Device Background. The parts are the device description, the regulatory classification, the predicate device or devices, and clinical experience with predicate or similar devices. The description covers size, materials, components, principle of operation, intended use per the proposed labeling and a summary of the Instructions for Use. The device's pathway decides what the second part lists and whether the third part is written at all.

**For every device,** the classification states FDA Class I, II or III with a rationale, and gives the product code if it is known.

**Then the pathway determines the entry:**

- On the 510(k) pathway, the protocol lists the K-number and clearance date.
- On the De Novo pathway, it lists the DEN-number and classification date.
- On the PMA (premarket approval) pathway, it lists the P-number and approval date.
- For an investigational device, it states "Investigational device, IDE application submitted/pending", where IDE is the investigational device exemption.

**Only the 510(k) pathway calls for the predicate part.** A predicate is the device against which substantial equivalence is argued. The protocol names it along with its manufacturer, its K-number and its indications for use. The equivalence argument rests on three similarities: intended use, with an explanation of how it is similar; technological characteristics, meaning materials, design and energy source; and performance data. Any differences from the predicate are listed together with a justification that they do not affect safety or effectiveness.

According to the skill's README, generated protocols are not medical, legal or regulatory advice and do not substitute for FDA Pre-Submission meetings.